**Need a citation. Has Anthropic published anything on the human-feedback training behind Claude?**

Yes. Anthropic's paper on RLHF is at https://arxiv.org/abs/2204.05862, and it is the place to go for more details. RLHF stands for reinforcement learning from human feedback, a technique that trains a pretrained language model to behave consistently with human preferences. People rank two or more example texts, and the model is encouraged to prefer outputs similar to those ranked higher. Claude has been trained using RLHF in order to be a more helpful assistant. Claude is based on a large language model that was both fine-tuned and trained with this technique.